# Troubleshooting Claude Code Bash sandboxing: close the sessions or restart?

Bash sandboxing confines Claude's shell commands in Claude Code to certain writable folders and hosts. Some of its problems are repaired with sessions closed, and others need a restart.

## Close sessions first, then repair files

**Symptom:** a new `HEAD`, `objects`, or `refs` file, link, or empty folder is gone after a sandboxed command ended. A new `.git` file or empty `.git` folder can vanish the same way.
**Fix:** close the Claude Code sessions in the folder that held the entry before you recreate it.

**Symptom:** a folder named like `refs.claude-sandbox-quarantine-<hex>` or `objects.claude-sandbox-quarantine-<hex>` has appeared.
**Fix:** Claude Code renamed a new folder that had contents, and those contents are intact. Close sessions in the parent folder, move the `HEAD` file or symlink out of that parent, and rename the folder back to `refs` or `objects`.

## Fix the cause, then restart

**Symptom:** `/status` lists `Sandbox not running`, or `/sandbox` offers only the **Dependencies** tab.
**Fix:** sandboxing never started, so commands can run unsandboxed. Resolve the reason shown there and restart Claude Code.

**Symptom:** commands are refused with `Sandbox is required`.
**Fix:** sandboxing failed in a session that requires it, such as one with the `sandbox.failIfUnavailable` setting on. Read the reason after `but failed to initialize:` or `stopped being available in this session:`, fix it, and restart.

**Symptom:** `Sandboxing is disabled for the rest of this session`.
**Fix:** initialization failed, Claude Code refused one command and turned sandboxing off, and later commands in the session run unsandboxed. Restart to retry. Turning on `sandbox.failIfUnavailable` makes Claude Code refuse sandboxed commands at the next failure instead.